Keeping an agent going through a long workflow, feeding feedback back to it and redirecting it partway through were things StackBlitz needed for Bolt, where generating a company's design system can take 40 minutes to an hour and a half. The team does all three with the stop hook, one of the hooks in the Claude Agent SDK. Anthropic's case study credits these hooks with making such runs feasible.